**Am I billed for runtime while the agent is just sitting there waiting?**

It depends on what it waits for. In a Claude Managed Agents session with async tools, runtime accrues whenever the session is `running`. That includes stretches where the agent does nothing but wait for a script or for a call the server runs. Runtime can also accrue while the server has paused scripts because the agent has a lot of unread output.

Waiting on you is the exception, with a condition. A call that needs your answer, such as an approval or a custom tool result, accrues no runtime once nothing else is running and the session is idle. If a script is still working alongside that call, runtime continues to accrue.